Picture a data pipeline that has an identity as an Okta service application and needs to call the Claude API. It requests a token from Okta's `/v1/token` endpoint using OAuth 2.0 `client_credentials` and gets back a signed JSON Web Token. It then exchanges that JWT with Anthropic and receives an access token with a short life. The pipeline must be able to reach `api.anthropic.com` as well as Okta for this to work. The pattern is called Workload Identity Federation with Okta.